Anthropic's Admin API, the home of the Claude Code Analytics API, has two access limits. It isn't available to organizations on the claude.ai Team plan. An individual Claude Console account also can't create an Admin API key; it must first set up an organization on the Organization settings page of the Claude Console, at `platform.claude.com/settings/organization`.